`--chrome` and `--no-chrome` are Claude Code command-line flags that control Chrome integration for one interactive session. Both take precedence over the `claudeInChromeDefaultEnabled` key in `~/.claude.json`, which sets whether interactive CLI sessions start with Chrome integration on. For example, when the key is `true`, this command starts a session without the integration:

```bash
claude --no-chrome
```